**Q: What is the Waybill.ge plugin for Claude actually for?**

Waybill.ge is a plugin listed in the Claude marketplace, and its purpose is to connect Claude to a company's financial systems in Georgia. Once connected, people can work with those systems in plain language. According to its listing, the plugin covers RS.GE e-waybills and e-invoices, petroleum special invoices, accounting in Balance.ge or 1C (OneSoft), QuickShipper deliveries, GeoNav vehicles, and accounts at Bank of Georgia, TBC Bank and ProCredit Bank. It also reaches the public company registry (NAPR) and official NBG exchange rates. Some of these connections allow actions, such as issuing e-waybills, while others are limited to read-only questions.